A subtitle-translation service built on the Claude API compares a bare one-line prompt with a carefully developed one. The developed prompt wins comfortably overall. On six lines of dialogue, however, the bare prompt passes and the better one fails, and the localisation lead starts wondering what to copy from the bare version.

Those six are inverted items: cases in an eval where a clearly weaker variant outscores a clearly stronger one. Such a result is far more often a bug in the case or the grader than a real inversion, which makes these items a handy smoke test of the eval itself.

Before changing any prompt, the lead should look closely at each one, reading both outputs, the reference translation and the grader's verdict. A wrong reference or a grader that rejects valid wording would explain the flip.